The context window in Claude Code is everything the model can "see" at once while it generates its next response. It includes the system prompt, the conversation so far, every tool call together with its output, and every file that has been read. Anthropic's guide "Using Claude Code: session management and 1M context", dated April 15, 2026, gives the size of Claude Code's context window as one million tokens.